**Since moving to our own runners, the Create PR button stays inactive. It worked on Anthropic-hosted sessions, so what changed?**

Most likely the branch was never pushed. Anthropic-hosted Claude Code cloud sessions run a `Stop` hook, the hook that fires when Claude finishes responding, and it prompts Claude to commit and push its work. The runner for self-hosted environments (public beta on Team and Enterprise plans) doesn't install such a hook. Without one, a session that ends with uncommitted changes leaves that work only on the runner's disk. The **Create PR** button in claude.ai/code remains inactive until the branch exists on the remote. You can add a `Stop` hook yourself in `~/.claude/settings.json` on the runner host.